Two outcomes are worth knowing when you retry an Enterprise Frontier Safeguards (beta) attach with the refused transcripts bucket left out. In the first, Anthropic accepts the Admin API request and the workspace gets `safeguards_storage` alone. This retry is open after any error that rejected `transcripts_storage`. In the second, you need a bucket able to receive Transcripts and Safety Cases, or help from your Anthropic account team, and the response signals it with `transcripts_storage_required`.